The "Retrieval Augmented Generation" (RAG) module of the Claude Academy course "Claude with Google Cloud's Vertex AI" begins with an introduction and continues to text chunking strategies and text embeddings. It then lays out the full RAG flow and its implementation. Later lessons cover BM25 lexical search, a multi-index RAG pipeline, reranking results and contextual retrieval.